# Annotated terminal session: from `.env` to a working agent on self-hosted Claude Managed Agents

These commands were typed on a machine running the quickstart stack for self-hosted Claude Managed Agents, with an agent already created.

```bash
export ANTHROPIC_BASE_URL=http://127.0.0.1:8400
export ANTHROPIC_API_KEY=$(grep '^CMA_SERVER__API_KEY=' .env | cut -d= -f2)
```

*Note 1.* The second line reads `.env` by a relative path, so it runs from the directory holding that file. It copies the value of `CMA_SERVER__API_KEY`, the server API key. A Kubernetes deployment sets the same pair of variables, and its port-forward has to keep running.

*Note 2.* From here on, the SDK and every `ant` command in this terminal reach the self-hosted server. The terminal is now reserved for that purpose: Claude Code and `docker compose` read these variables too and don't belong in it.

```bash
ant beta:environments list
export AGENT_ID=agent_011CYm1BLqPXpQRk5khsSXrs
export ENVIRONMENT_ID=env_01595EKxaaTTGwwY3kyXdtbs
```

*Note 3.* The listing pairs names with IDs. Look for `compose-sandbox` on the quickstart stack, or `default` after a Helm chart install. With your own workers, the ID is the one the admin CLI printed. The two IDs above are examples to replace.

The last step is a Python script run from the same terminal:

```python
import os

from anthropic import Anthropic

client = Anthropic()

session = client.beta.sessions.create(
    agent=os.environ["AGENT_ID"],
    environment_id=os.environ["ENVIRONMENT_ID"],
    initial_events=[
        {
            "type": "user.message",
            "content": [{"type": "text", "text": "Count the files in the working directory."}],
        },
    ],
)
print(session.id)
```

*Note 4.* One request both creates the session and hands it the opening message, through `initial_events`. The printed ID starts with `sesn_`, and the agent is already at work.